**Giving one team a budget of its own**

An online bike retailer's platform engineer gave the marketing team its own workspace with a monthly limit. Later, marketing's ad-copy scripts turned out to be sending requests through the support team's workspace. Everyone shares one Google Cloud project on Claude Models on Google Cloud (Anthropic managed).

A workspace limit alone isn't enough to restrict a team. IAM roles, the Google Cloud permissions that grant access, let the team use every workspace in the project when they are granted on that project.

The fix is to give the team its own Google Cloud project and set a limit for that project's Anthropic organization. The engineer opens the Claude Console for that organization, goes to `platform.claude.com/spending/spend-limits`, and sets **Monthly spend limit**. The new project also needs `claude.googleapis.com` and `anthropic-managed-claude.cloudpartnerservices.goog` enabled, as does every project that calls this offering.